A PHP crowdfunding site passes a token when it builds its Claude client, yet request traces showed the server's environment key traveling along with it. That was how versions of the Anthropic PHP SDK before v1 behaved.

In v1, the release for API version `2026-10-21`, `Anthropic\Client` takes one credential from `apiKey`, `authToken`, or `credentials`. The one passed is used alone, with nothing read from the environment or a profile on disk. Even with `ANTHROPIC_API_KEY` set, this client sends the token:

```php
$client = new Client(authToken: $token);
```

Passing more than one throws `\InvalidArgumentException`, as `new Client(apiKey: $key, authToken: $token)` does. Only `null` means "not passed". An empty string counts as passed, so `new Client(apiKey: '')` sends no credential at all. A setting that may be blank should be converted to `null` first.